**I've been auditing workbooks for years by clicking through each tab. Do I need to tell Claude in Excel which errors to hunt for?**

Not to get started. After Claude in Excel reads a workbook, it proactively identifies problems across multiple sheets, including reconciliation gaps, duplicate entries and missing data. It presents everything it found upfront, so you aren't discovering issues one at a time as you click through tabs.

You then decide the order of work. In the Claude Academy tutorial on an ASC 606 revenue recognition model, Claude lists a reconciliation gap, a duplicate, a missing entry and some flagged items together. The accountant picks a starting point by replying, "Yes, please look at the reconciliation issue first."